# Pre-flight checklist: a Terraform job for Claude Managed Agents on Amazon Bedrock

Run through these checks before the first `terraform apply` with the Anthropic Terraform provider on `platform = "bedrock"`. They assume a provider block like this one:

```hcl
provider "anthropic" {
  platform       = "bedrock"
  aws_region     = "us-east-1"
  aws_account_id = "123456789012"
  workspace_id   = "proj_01AbCdEf23GhIj"
}
```

1. **The required arguments are present.** `platform`, `aws_region` and `aws_account_id` must all be set. Only `workspace_id` may be left out.
2. **The region offers the service.** `aws_region` has to be one of the AWS regions where Claude Managed Agents is available.
3. **The AWS credentials match the account.** Requests are signed with credentials from the default AWS credential provider chain, or from the AWS profile that `aws_profile` names. The provider compares their account with `aws_account_id` and stops on a mismatch.
4. **No Bedrock API key is in the environment.** Claude Managed Agents doesn't accept an Amazon Bedrock API key. When `AWS_BEARER_TOKEN_BEDROCK` is set, the provider stops, so clear it in the job or shell:

   ```bash
   unset AWS_BEARER_TOKEN_BEDROCK
   terraform apply
   ```

5. **The block holds none of the unavailable arguments.** Five arguments can't be used on this platform: `organization_id`, `profile`, `api_key`, `auth_token` and `base_url`.

The fifth check includes a near-collision of names. `profile` is on the unavailable list, while `aws_profile` is the argument that works on Amazon Bedrock and selects an AWS credentials profile. A job that should always sign with one named set of AWS credentials sets `aws_profile`.